ContentBlockStart and ContentBlockStop are the two events that bracket a content block in a Claude API stream. ContentBlockStart announces a new block, which may hold text, tool use or other content. ContentBlockStop reports that the current block has been completed. The ContentBlockDelta events, which carry chunks of generated text, arrive between the two.